Gareth inherited a repository whose automated Claude reviews were set up long ago by a colleague who has left. A newer repository in the same company has a review file that looks slightly different, and Gareth wants to bring the old one up to date without starting over.

A Claude Code GitHub Actions review workflow file made before v2.1.229 is updated with two additions. First, Gareth adds this flag to the workflow's `prompt` line, placed as it is in the review example of the Claude Code GitHub Actions documentation:

```text
--comment
```

Second, he copies the `claude_args` line from that same review example into his file. Both edits belong to the update, so he makes the two together. These instructions apply to review workflow files created before v2.1.229.